Botify MCP lists 24 tools on its Claude marketplace page, and seven of them have names that begin with `google_`. Six of these are `google_ads_keyword_suggestions`, `google_ai_mode`, `google_knowledge_graph`, `google_people_also_ask`, `google_serp` and `google_trends`, and the seventh is `google_url_inspection`. The plugin's stated role is to bring GEO and SEO data from Botify into Claude.